A university research office charges Claude costs to grants through a `cost_code` tag on each project. Two labs upgraded their projects. One lab's spending still appears under its code, while part of the other's has no value.

Upgrading a classic project, which bundles chats and keeps its `claude_proj_` ID, creates a project with a separate `chan_` ID. In Claude Platform's Usage and Cost Analytics API reports by project tag (beta, header `analytics-usage-cost-2026-08-24`), the result depends on whether the upgrade copied the classic project's tags.

If it did, usage under both IDs sits under the same tag value until a tag changes on one of them. If it didn't, usage under the `chan_` ID from before a tag is set on that ID has no tag value. The office sets the tag on the `chan_` ID and finds usage without a value through an empty filter entry:

```
tags[claude_project][cost_code][]=
```